The `id` of a rate-limit group, as returned by the `anthropic_rate_limits` data source of the Anthropic Terraform provider (public beta), is an opaque identifier such as `rlg_01VPTCmyiu5ZLsWkcxYG2pY8`. It is the same in every organization and never changes. The rate-limit entry that contains the group has its own `id`, and that one differs per organization.

```hcl
data "anthropic_rate_limits" "files" {
  group_type = "files"
}

output "files_group_id" {
  value = data.anthropic_rate_limits.files.items[0].group.files.id
}
```